**Surely the EFS `review` role opens Transcripts, since reviewing is in its name?**

It can't. In Enterprise Frontier Safeguards (EFS, in beta) customer-owned storage on Amazon S3, the `review` IAM role has no ability to read a Transcript. Its work sits under the four `review-` prefixes: `review-cases/`, `review-summaries/`, `review-notices/` and `review-responses/`.

The `transcripts` role can't read a Transcript either. Through that role, Anthropic writes Transcripts under `transcripts/`, and it can list their versions and permanently delete them. Both roles have `kms:GenerateDataKey` and `kms:Decrypt` on the bucket's KMS key, and the limit on reading Transcripts still holds for both.